**`match` lists and how they combine in Claude Tag**

`match` in a Claude Tag domain entry (an allow or block entry of a Bundle) accepts four lists: `hosts`, `ports`, `methods` and `path_patterns`. A request matches when it fits at least one item in each of them.

```json
{"hosts": ["a.example.com", "b.example.com"], "methods": ["GET", "POST"], "path_patterns": null}
```

Here either host qualifies with either method, and `null` for `path_patterns` matches every path. `hosts` has no default and is required, whereas the other three get defaults when left out of a new entry. The Claude Tag API is in beta for Claude Enterprise organizations only.